A property-management assistant files maintenance tickets through a tool. Its developer finds an odd reply in the logs: one model declined, another finished the answer normally, and yet the message still includes a ticket request.

This can happen on the Claude API after a model fallback. A message whose `stop_reason` is `"end_turn"` can still hold the `tool_use` block (the tool call) made by the model that refused. That leftover call should not be executed. In the TypeScript SDK's streaming beta tool runner, built with `client.beta.messages.toolRunner` and `stream: true`, the outer loop breaks on this combination:

```typescript
for await (const messageStream of runner) {
  const message = await messageStream.finalMessage();
  const hasToolUse = message.content.some((b) => b.type === "tool_use");
  if (message.stop_reason === "refusal") break;
  if (hasToolUse && message.stop_reason === "end_turn") break;
}
```

A check for `refusal` alone would miss the case, since the turn reports `end_turn`.